A robotics student named Tunde keeps his code and compilers in a Linux environment on his Windows laptop. He wants Claude Code to work with those Linux tools, and he has a PowerShell window open, ready to paste the Windows installer.

That is the wrong window. His Linux environment is WSL, and Claude Code for WSL is installed from inside it. He opens his WSL distribution and runs the Linux installer:

```bash
curl -fsSL https://claude.ai/install.sh | bash
```

Launching follows the same rule. He types `claude` in the WSL terminal, in his project folder, rather than in PowerShell or CMD. WSL setups do not need Git for Windows. WSL 2 suits Linux toolchains and supports sandboxed command execution; WSL 1 is the option when WSL 2 is unavailable, and it does not support sandboxing.